Building and testing an authentication application does not require an Ory Network project when a local Ory stack is running. In that stack a gateway listens on port 4000, Hydra handles OAuth2, Keto handles permissions and Kratos handles identity. Claude Code users can run it through ory-local-dev, a skill included in Ory's Ory Agent Plugin in the Claude plugin marketplace.